**Exit codes 2, 130 and 143 from plugin evals**

*`claude plugin eval` (Claude Code) returned 2 in CI with `--json results.json`. Meaning? I've seen 130 and 143 too.*

Exit 2 marks a partial run. Either the `--max-cost-usd` cost ceiling was hit, or your credential was rejected before or at the first run. `results.json` is still written, with `partial: true` and the reason, so read it to see which happened.

The other two codes mean the command was stopped:

| Exit code | Meaning |
| :- | :- |
| 130 | Interrupted. Partial results are written |
| 143 | Terminated, such as by a CI timeout |

All three differ from exit 1, which signals a failed suite, for example a case scoring below `--threshold`.